**I assume updating a Zoom Room's profile is a PUT on the room's URL. Correct?**

No, the method is `PATCH`. In the Zoom Rooms API, as listed in the Rooms reference of the Zoom plugin for Claude, the path `/rooms/{roomId}` accepts three methods:

```
GET    /rooms/{roomId}   # Get Zoom Room profile (getZRProfile)
PATCH  /rooms/{roomId}   # Update a Zoom Room profile (updateRoomProfile)
DELETE /rooms/{roomId}   # Delete a Zoom Room (deleteAZoomRoom)
```

So `GET` reads the profile, `PATCH` changes it, and `DELETE` removes the room itself. Each name in parentheses is the operation ID from Zoom's OpenAPI document. Put the base URL `https://api.zoom.us/v2` in front of the path, and replace `{roomId}` with the room's ID.